A technical lead reviewing a junior's C++ video client for a real-estate agency finds the calls in a confusing order. He wants a reference sequence, from launch to both faces on screen, to check the code against.

The Zoom plugin's UI Integration Guide for Zoom Video SDK Windows gives this Win32 flow:

1. Call `CreateZoomVideoSDKObj()`.
2. Initialize the SDK with params.
3. Create and register a custom delegate, `CustomZoomDelegate`, the class that receives SDK callbacks.
4. Join the session.
5. On the start-video click (`IDC_START_VIDEO`), call `startVideo()` to transmit your camera, `startVideoCanvasPreview(selfHwnd)` to see yourself, and `subscribeWithView(remoteHwnd)` to see others.
6. The SDK renders directly to the HWNDs, the window handles of the video panels.

The three calls in step 5 do separate jobs: sending the camera, showing the self-view and showing remote participants. The lead can check that all three follow the join and that the delegate is registered before it.